**Capability set by API format in Claude Code**

The API format Claude Code uses with an LLM gateway controls how much of its capability set it sends. In the Amazon Bedrock format or the format of Google Cloud's Agent Platform (formerly Vertex AI), Claude Code limits itself to the subset those providers accept. In the Anthropic Messages format, it sends everything. That stays true when the gateway forwards the traffic to an Amazon Bedrock or Agent Platform upstream, so such a gateway receives the full set and has to bridge the difference.